# Anatomy of an Academy enrollment object

Claude Enterprise organizations can read their members' Claude Academy progress through the Claude API's beta List Academy Enrollments endpoint, `GET /v1/organizations/academy/enrollments`. It is unavailable to Claude Platform (Claude Console) organizations and to organizations with HIPAA readiness enabled. The response's `data` array holds enrollments, each recording one member in one course with nine fields: `id`, `actor`, `badge_issued_at`, `course_id`, `course_title`, `created_at`, `status`, `type` and `updated_at`.

**Identity of the record.** The `type` field is `"academy_enrollment"`. The `id` is a tagged ID that begins with `acen_`, as in `acen_01HXYZABCDEFGH`.

**The member.** The `actor` object says whose enrollment it is. For a user it looks like this:

```json
"actor": {
  "email_address": "user@example.com",
  "type": "user_actor",
  "user_id": "user_01WxYzAbCdEfGhJkMnPqRsTu"
}
```

Other kinds of actor can be added, so a client checks `actor.type` before it reads `email_address` or `user_id`.

**The course and the progress.** The course is named by `course_id` and `course_title`, while `status` describes how far the member got.

**The three timestamps.** All three use the RFC 3339 format, for example `2026-12-08T18:04:10Z`.

- `created_at` is when the member first enrolled.
- `badge_issued_at` is when the member's badge for the course was issued. It is null as long as the member has no badge.
- `updated_at` is the latest of three moments: when Claude Academy recorded the enrollment, when `status` or `badge_issued_at` last changed, and when the member moved the enrollment to this organization.